For a question like the one below, the key finding or insight should come first in the reply:

```
/analyze What's causing the increase in support ticket volume over the past 3 months? Break down by category and priority.
```

Supporting tables and/or visualizations follow, together with notes on methodology, any caveats, and suggested follow-up questions. Anthropic's Data Analyst plugin classes this example as a full analysis, and its `/analyze` skill gives Claude that presentation format for the category.